Keeping an up-to-date local copy of every plugin archive in a Claude Enterprise organization comes down to three rules in the Plugins API. First, never refetch a version: its contents are fixed, and each fetch is counted against the limit on read requests. Second, treat an unfamiliar `latest_version_id` or `served_version_id` as the cue to list that plugin's versions. Third, build file names from the plugin ID and version ID, since the suggested name comes from the plugin's name and can repeat. That suggested name arrives in the `Content-Disposition` header.